A wholesale bakery already provisions its servers with Terraform and now wants the same project to manage the Claude agent that confirms morning orders. The first step is telling Terraform which plugin to download.

The root of the project declares the Anthropic Terraform provider:

```hcl
terraform {
  required_providers {
    anthropic = {
      source  = "anthropics/anthropic"
      version = "~> 0.3.0" # replace with the newest minor version on the Registry
    }
  }
}
```

`anthropics/anthropic` is the only official source address. The `~> 0.3.0` value is a starting point, and the developer looks up the newest minor version on the Terraform Registry and writes that in. The provider is in beta, so breaking changes are expected. Any module that uses the provider repeats the entry without `version`. The project runs on Terraform 1.11 or later and commits `.terraform.lock.hcl`.